Restoring a database backup touches three kinds of agent work in self-hosted Claude Managed Agents:

- **Workspace files:** a session created since the backup loses its `/workspace` files unless the operator copies them.
- **Files API outputs:** any output written after the backup is lost. Download the needed ones while the new release is still running.
- **Unfinished turns:** these run again, which means that their tool calls can repeat.